**The "experiments" file in AI Fluency for Scientists**

The "experiments" file is a table that Claude adds to the learner's folder during AI Fluency for Scientists, a beta Claude Academy course. It has three columns, Experiment, Hypothesis and Results, and five rows, one for each experiment the learner will try with AI. Claude fills in the first two columns and leaves Results empty. The learner enters a result each time they try an experiment.